The share of traffic that arrived without a user profile ID is found by comparing `requests` in a usage report's `null` row with the sum over every row, after paging to the end. That row collects usage naming no profile. To get the report, pick a brief recent window like one day, omit `time_bucket_width`, and send `limit=1000` with `group_by[]=user_profile_id` to the usage endpoint of the beta Usage and Cost Analytics API. This works for the Claude API and Claude Models on Google Cloud (Anthropic managed).